Generating certificates and running containers are both part of a local test of MCP tunnels, a Claude Platform research preview. The containers call for Docker with Docker Compose on a machine that has outbound internet access. The certificates call for OpenSSL 1.1.1 or newer. Whether OpenSSL needs installing depends on the operating system: macOS and most Linux distributions already include it, while a Windows user installs it and makes sure the `openssl` binary is found on the `PATH`.